What a compaction summary retains for a Claude agent depends on the prompt that requests it. One short instruction names three things to keep: "Summarize the following agent transcript, preserving key decisions, facts learned, and open threads. Be concise." The conversation follows as plain text inside `<transcript>` tags:

```python
content = (
    "Summarize the following agent transcript, preserving key "
    "decisions, facts learned, and open threads. Be concise.\n\n"
    f"<transcript>\n{transcript}\n</transcript>"
)
```

Sent as the user message of a single `client.messages.create` request with `max_tokens=1024`, this text is the whole summarizing step of `demo_compact`, the hand-built Python compaction sample that appeared in the Claude Cookbook on March 20, 2026.